**Q: Need an example: Claude Code plugin that ships a formatter script and runs it after file changes.**

Put this in the plugin's `hooks/hooks.json`:

```json
{
  "description": "Automatic code formatting",
  "hooks": {
    "PostToolUse": [
      {
        "matcher": "Write|Edit",
        "hooks": [
          {
            "type": "command",
            "command": "${CLAUDE_PLUGIN_ROOT}/scripts/format.sh",
            "args": [],
            "timeout": 30
          }
        ]
      }
    ]
  }
}
```

The hook fires on `PostToolUse` after Write or Edit tool calls and runs `scripts/format.sh` with a `timeout` of 30. `${CLAUDE_PLUGIN_ROOT}` is the plugin's installation directory, so the bundled script is found regardless of the working directory. The top-level `description` is optional. Once the plugin is enabled, this hook merges with the user's own user and project hooks.